The model-update skill in Anthropic's anthropics/financial-services repository gives Claude a table template for entering reported actuals after an earnings release. Its columns are Line Item, Prior Estimate, Actual, Delta and Notes. Its rows are Revenue, Gross Margin, Operating Expenses, EBITDA (earnings before interest, taxes, depreciation and amortization), EPS (earnings per share), and two placeholders, [Key metric 1] and [Key metric 2]. If segment detail is applicable, Claude is also told to update each segment's revenue and margin and to note any segment mix shifts.